Students using a math tutoring app stare at an empty answer box for many seconds, while the developer's logs say the Claude API response began almost immediately. He tries changing whether the model's thinking is displayed, and the answer text still comes late.

Both observations are correct because they concern different measures. Time to first token (TTFT) stops at the first token of any kind, thinking included. Time to first visible output stops at the first text or the start of a tool call. When the model thinks first, that visible output comes only once the thinking is done, whatever the display setting, so it can trail TTFT by many seconds.

He should log time to first visible output, since it matches what students feel. Hiding thinking does not remove the wait, because thinking tokens count as output whether or not they are displayed.